A developer supporting a city book club wants one running log of each Zoom discussion, with spoken remarks and typed messages both shown as readable text under each person's name.

Two callbacks in the `@zoom/rtms` SDK, which receives Zoom RTMS media, supply this, as shown in the SDK Quickstart of the partner-built Zoom plugin (anthropics/knowledge-work-plugins repository). `client.onTranscriptData` delivers real-time speech-to-text from Zoom, and `client.onChatData` delivers chat messages. Both have the signature `(buffer, timestamp, metadata)`. The content arrives as a buffer, so she decodes it with `toString('utf8')`, and she reads the speaker or sender from `metadata.userName`.

```javascript
client.onTranscriptData((buffer, timestamp, metadata) => {
  const text = buffer.toString('utf8');
  console.log(`[${metadata.userName}]: ${text}`);
});

client.onChatData((buffer, timestamp, metadata) => {
  const text = buffer.toString('utf8');
  console.log(`[Chat] ${metadata.userName}: ${text}`);
});
```